**Four choices to settle before running any Claude CMEK command on Azure**

Some steps in setting up a customer-managed encryption key (CMEK) with Azure Key Vault have lasting effects, and they deserve a decision in advance.

The first is purge protection. A vault that holds a Claude CMEK key needs `enablePurgeProtection` set to `true`, alongside `enableRbacAuthorization`. A value of `false` or `null` means purge protection has to be switched on before anything else, and once on it can't be turned off again. Pick a vault for which that is acceptable.

The second is the key type. Anthropic strongly recommends a 256-bit AES key (`--kty oct-HSM --size 256`) for every new key, and AES requires a Premium vault. RSA keys are supported too, but moving an existing key to AES isn't currently supported. Once an RSA key is in use for CMEK, don't add an AES version to it.

The third is the key's name. Passing `az keyvault key create` a `--name` that another key in the vault already has adds a new version to that existing key. Choose a name that is unused in the vault.

The fourth applies to Claude Platform and concerns the workspace. It must be a workspace that retains data. A new one is ideal, because data that already exists in a workspace remains under Anthropic's key after CMEK is set up.